To find out which workspaces are on the list of a Claude API telemetry destination (a registered OpenTelemetry destination), retrieving the destination itself is not enough. For destinations of the `include` or `exclude` kind, the destination object leaves the workspace list out. The first request below reads the destination's configuration, state and most recent delivery results, and the second reads its list:

```
GET /v1/organizations/telemetry_destinations/{destination_id}
GET /v1/organizations/telemetry_destinations/{destination_id}/workspaces
```

The second operation is List Telemetry Destination Workspaces.